The Claude Agent SDK is Anthropic's software development kit for building AI agents in code. An agent created with it has the capabilities of Claude Code, and the developer builds that agent programmatically. The TypeScript edition of the Claude Agent SDK is distributed on npm under the package name `@anthropic-ai/claude-agent-sdk`.